**Q: I'm filling in a model comparison table for my team. What goes in the "data retention" cell for Claude Fable 5.2?**

Write "30 days, required." Claude Fable 5.2 (`claude-fable-5-2`) has a retention requirement that is specific to the model: data retention of 30 days. Add a second note that the model isn't offered under legacy zero data retention, which Anthropic abbreviates as Legacy ZDR. That rule has one exception, which is express authorization by Anthropic; without it, Claude Fable 5.2 can't be used under Legacy ZDR. For a link to put beside the cell, use the Model-specific data retention requirements material in the Claude Platform docs.